Faster, more accurate resolution of customer issues and fewer repetitive tasks are the gains reported for human agents who receive summaries and context-aware suggestions from Claude in Amazon Bedrock. Client companies get something as well, since self-service knowledge allows their users to find answers with no live agent involved. Both claims come from the Claude customer case study on Humach, a customer experience solutions provider, and that study does not specify a Claude version.